Getting around an obstacle is allotted 1 day and results in a Problem Inversion Analysis, the output of Skill 7, Problem Inversion. Preparing to treat crises as opportunities takes 2 days and results in an Adversity Playbook from Skill 6, Adversity Response. Planning decision points and the "altitude dance" also takes 2 days and results in a Decision Tree Map from Skill 5, Decision Tree Navigation. All three belong to the nine-skill framework of the scientific-problem-selection skill in the Bio-Research plugin of Anthropic's knowledge-work-plugins repository.